`client.organization.retrieve()` is the Claude Admin API method in the Python SDK that returns the organization a credential belongs to. The returned object includes the organization's `id` and `name`. It works from the default client: put an Admin API key in the `ANTHROPIC_API_KEY` environment variable, and `anthropic.Anthropic()` reads it with no constructor arguments.

```python
client = anthropic.Anthropic()

organization = client.organization.retrieve()

print(f"id: {organization.id}")
print(f"name: {organization.name}")
```